**We run Claude Models on Google Cloud (Anthropic managed), and I'd like to automate some admin chores. What parts of the Admin API can I call there?**

Using the organization-level base URL and the platform's credentials, you can call:

- **Workspaces:** create, get, list, update, and archive on `/v1/organizations/workspaces`.
- **External keys,** for customer-managed encryption keys (CMEK): create, get, list, update, and delete on `/v1/organizations/external_keys`.
- **Usage and Cost Analytics API (beta):** `/v1/organizations/analytics/usage` and `/v1/organizations/analytics/cost`.
- **Legacy Usage and Cost API:** its usage endpoint, `/v1/organizations/usage_report/messages`.
- **Rate Limits API reads:** `GET /v1/organizations/rate_limits` and `GET /v1/organizations/workspaces/{workspace_id}/rate_limits`.
- **Telemetry destinations API:** its endpoints let you send OpenTelemetry traces to your observability platform.